**The `display_name` body parameter of Create Tunnel**

`display_name` is the only body parameter that Create Tunnel (`POST /v1/tunnels`) takes in the Claude API. It is optional, accepts a string or null, and gives the MCP (Model Context Protocol) tunnel a human-readable name. A string value must be 1 to 255 characters long. The Tunnels API is in research preview, requires `anthropic-beta: mcp-tunnels-2026-06-22`, and may change without a deprecation period.

```json
{
  "display_name": "Internal MCP servers"
}
```